The product-management plugin's competitive-brief skill, published by Anthropic, offers four strategic responses to a significant market trend. Lead means investing early and trying to define the category or approach, which is high risk and high reward. Fast follow means waiting for early signals of customer demand and then moving quickly, with lower risk but more difficulty differentiating. Monitor means tracking the trend without investing yet and setting triggers for when to act. Ignore means explicitly deciding the trend is not relevant to your strategy and documenting why.